Keeping a cached prompt for an hour in the Claude Messages API does not call for a different cache type. The marker still says `"type": "ephemeral"`, and the lifetime is added as a second entry in the same object, written as a string and not as a number:

```json
"cache_control": {"type": "ephemeral", "ttl": "1h"}
```

The entry that requests the one-hour lifetime is `ttl` (time to live), and the value to give it is `"1h"`.